**Raw data access in the Zoom Meeting SDK on Linux**

Raw data access is permission-gated in the Zoom Meeting SDK on Linux. The Linux reference of the Meeting SDK skill in the Zoom plugin, a partner-built Claude plugin in the anthropics/knowledge-work-plugins GitHub repository, lists four qualifying conditions. An app needs one of them: host status, co-host status, recording permission from the host, or a recording token, which the reference identifies as `app_privilege_token`. Any single condition is enough.